# Support thread: one request template, several Claude models, mixed results

**Customer:** We send the same Chat Completions request to several Claude models through the OpenAI SDK compatibility layer, the feature that lets OpenAI SDK code call the Claude API. The template sets `temperature` to 0.2, `tool_choice` to `"required"` and `reasoning_effort`. Claude Opus 4.8 returns a 400 error. Why?

**Engineer:** Start with `temperature`. Claude 4.7 and later models, which include Claude Opus 4.8, and Claude Mythos Preview return a 400 error for any `temperature` below 1. They do the same for a `top_p` other than `0.99`. Leave both fields out.

**Customer:** Could we keep 0.2 for the models that accept it?

**Engineer:** That depends on whether you rely on Claude's text watermark. Depending on the model, text generated with `temperature` or `top_p` at a value other than the Claude API's default might not carry it. If the watermark matters to your application, send neither parameter.

**Customer:** We removed both. Is the rest of the template safe?

**Engineer:** Not on every model. A `tool_choice` that forces a tool call, meaning `"required"` or a named function, returns a 400 error on some models. Change it to `"auto"`.

**Customer:** Done, and the calls succeed. Changing `reasoning_effort` seems to do nothing, though.

**Engineer:** The layer ignores `reasoning_effort`. It also ignores most other unsupported fields without raising an error, so success tells you the request was accepted and nothing about whether each field took effect.

**Resolution:** `temperature` and `reasoning_effort` removed, `top_p` never added, `tool_choice` set to `"auto"`.